A reply from `claude-sonnet-5-5` can be made to end the moment its summary is finished, with the closing `</summary>` tag already absent from the text. This is how the Python summarization requests behave in the Claude Cookbook guide "Summarization with Claude", where the prompt asks for a summary inside `<summary></summary>` tags. Only the opening tag is left for the code to deal with. Both effects come from passing the closing tag as a stop sequence, a string at which generation halts, through the `stop_sequences` parameter of `client.messages.create`:

```python
stop_sequences=["</summary>"],
```